**How can I tell whether the advisor tool suits my traffic?** *Someone on my team keeps suggesting it for our Claude app and I'm not sure what to check.*

Check two properties. The first is the mix: the pattern fits traffic made up mostly of routine cases with a few hard ones. A cheaper Claude model acts as the driver that handles the work, and it consults the advisor tool for the hard cases.

The second is the gate, meaning a cheap signal that decides when the consult happens. Without one, the cheaper driver has to recognize hard cases by itself, and that is where the pattern gets risky. Multi-model setups exchange cost for intelligence, so apply the free wins such as prompt caching first and validate the advisor setup against an eval before keeping it.